The Activity Feed, part of Anthropic's Compliance API, holds organization-wide activity events. In a Claude Console organization it can be read with a Console Admin API key, while a token with the `org:admin` scope has no access to it. Timing also matters: the Compliance API has to be enabled before the key is created. Any key made earlier is unable to read the feed and needs to be replaced with a new key.